A demand-generation manager ran webinars all spring and is asked which prospects turned into real customers and deals. He needs to follow each prospect forward to whatever it became.

Salesforce records this on the `Lead` object. The salesforce-api skill reference in Anthropic's claude-tag-plugins repository gives its common fields as `FirstName`, `LastName`, `Email`, `Company`, `Status`, `LeadSource`, `Rating` and `OwnerId`, together with four conversion fields: `IsConverted`, `ConvertedAccountId`, `ConvertedContactId` and `ConvertedOpportunityId`.

Filtering on `IsConverted` picks out the converted leads, and the three `Converted...Id` fields give the account, contact and opportunity IDs. In SOQL, the Salesforce query language:

```
SELECT LastName, Company, LeadSource,
       ConvertedAccountId, ConvertedContactId, ConvertedOpportunityId
FROM Lead
WHERE IsConverted=true
```

With an ID in hand, he can read the record through `GET /sobjects/{type}/{id}`, for example using `Opportunity` as the type.